**How retries and timeouts interact in the Anthropic Go SDK**

A single call through the Anthropic Go SDK can turn into several attempts, because the SDK retries certain failures. Reasoning about time limits therefore means separating limits on one attempt from limits on the whole call.

Two defaults apply per attempt. An attempt at a non-streaming Messages request times out after 10 minutes. Separately, for every request to the Claude API, the default HTTP client gives up if the response headers have not arrived within 10 minutes. The overall duration of a stream is bounded by neither of these.

The whole call is governed by the Go context. A deadline created with `context.WithTimeout` covers the first attempt and all retries together, and its clock keeps running when a retry begins. The per-attempt counterpart is `option.WithRequestTimeout()`:

```go
ctx, cancel := context.WithTimeout(context.Background(), 5*time.Minute) // all attempts
defer cancel()

message, err := client.Messages.New(ctx, anthropic.MessageNewParams{
	MaxTokens: 1024,
	Messages: []anthropic.MessageParam{
		anthropic.NewUserMessage(anthropic.NewTextBlock("What is a quaternion?")),
	},
	Model: anthropic.ModelClaudeOpus5_6,
}, option.WithRequestTimeout(20*time.Second)) // each attempt
```

How many attempts happen depends partly on the method. Some create methods, `client.Beta.Agents.New()` among them, follow a narrower policy so that they never produce duplicate resources. They are retried only after a 429 Too Many Requests response, or when the SDK could not connect and so never sent anything. The API has not processed the request in either situation, which makes a second attempt safe.

Every other error from these create methods comes straight back to the caller, and an `x-should-retry: true` response header does not change that. A timeout or dropped connection that occurs after the request went out, or a server error, leaves the outcome unknown: the resource may have been created. Look for it before repeating the call.